**Which environment variables does a GitHub Actions job need to reach the Claude API through federation?**

Workload Identity Federation (WIF) lets the job trade a GitHub identity token for a short-lived Anthropic access token. Put these five variables on the job:

```yaml
env:
  ANTHROPIC_FEDERATION_RULE_ID: fdrl_...
  ANTHROPIC_ORGANIZATION_ID: 00000000-0000-0000-0000-000000000000
  ANTHROPIC_SERVICE_ACCOUNT_ID: svac_...
  ANTHROPIC_WORKSPACE_ID: wrkspc_...
  ANTHROPIC_IDENTITY_TOKEN_FILE: /tmp/gha-jwt
```

The rule ID points to the federation rule, which decides which workflow runs may authenticate. The organization ID is a UUID, and the service account ID begins with `svac_`. `ANTHROPIC_IDENTITY_TOKEN_FILE` is the path where the job writes GitHub's token. You must include `ANTHROPIC_WORKSPACE_ID` when the rule covers more than one workspace.